A biology teacher finds a confusing chart in an online article and wants Claude to explain it. Her usual routine on the Mac is to take a screenshot, find the saved file, open Claude and upload it. Quick entry in Claude Desktop, which opens Claude from any app, folds these steps together.

She double-taps the Option key, the default shortcut once it is enabled. A "Drag to take a screenshot" prompt appears by her cursor. She clicks and drags across the chart, and the selected area is attached to her message as a screenshot. She can then type her question and send it.

Capturing screenshots requires the macOS Screen recording permission, found in System Settings > Privacy & Security. Quick entry also needs macOS 12 or later and Claude Desktop running, in the background if she prefers.